**Testing a Claude API latency change on an eval slice**

An eval slice is a portion of the project's quality test set. It is the fallback when the budget can't pay for repeated runs on the whole eval, such as running the current setup twice to see the noise. A Claude API latency change can be tested on the slice, but the outcome is reported as a direction, not a number.